Console output for a Claude Managed Agents (beta) run in C# has two sources that only print and never stop the loop: the agent's words and session errors. The words sit in the text blocks of `BetaManagedAgentsAgentMessageEvent`, reached by mapping `Content` to each `Value` and filtering by type. Errors arrive as `BetaManagedAgentsSessionErrorEvent`. After logging one, carry on reading, because a session that gives up says so with a later idle or terminated event.

```csharp
if (e.Value is BetaManagedAgentsAgentMessageEvent message)
    foreach (var block in message.Content.Select(b => b.Value).OfType<BetaManagedAgentsTextBlock>())
        Console.WriteLine(block.Text);
else if (e.Value is BetaManagedAgentsSessionErrorEvent error)
    Console.Error.WriteLine(error.Error.Type.Raw()); // no break out of the loop
```